**`modal_sandbox_webhook.py`**

`modal_sandbox_webhook.py` is the Modal app in the Modal demo of the `anthropics/claude-quickstarts` repository. It does four things in order. First it receives Anthropic's `session.status_run_started` webhook. It then verifies the delivery, drains the work queue of the self-hosted environment (an environment that acts as a queue of sessions to be run on your own infrastructure), and starts one Modal Sandbox for every session it claims. Verification and draining use these two SDK calls:

```python
client.beta.webhooks.unwrap()
client.beta.environments.work.poller(drain=True, auto_stop=False)
```